**User input after `end_turn`, with async calls pending**

User input that arrives after Claude's `end_turn`, while the application awaits async tool results on the Claude API, is handled by checking what is ready. With no result available, the user's message goes out as usual and the call stays running. With a result available, its `tool_result` block precedes the user's text in one message. Claude Haiku 5.5 is the exception: it disregards a late result more often when user text shares the message, so the result gets its own request and the text follows Claude's response.